**Members in the order they joined**

For a member list of Acme Engineering (`uuid` `91012d09-e48b-438e-a489-1bebfd8fa6f9`, taken from List organizations) with the earliest joiners at the top, this cURL request to the Claude Compliance API asks for a page with `limit=500`:

```bash
curl --fail-with-body -sS -G \
  "https://api.anthropic.com/v1/compliance/organizations/91012d09-e48b-438e-a489-1bebfd8fa6f9/users" \
  -H "x-api-key: $ANTHROPIC_COMPLIANCE_ACCESS_KEY" \
  -H "anthropic-version: 2026-10-21" \
  --data-urlencode "limit=500"
```

Every member arrives with `id`, `full_name`, `email`, `organization_role`, and `created_at`. The Compliance Access Key must hold `read:compliance_user_data`. This endpoint is named List organization users.